Each of the eleven places where a parcel-tracking chatbot calls Claude has its own stopwatch code that abandons the request after a fixed wait. The C# team would like to state the deadline once, where the client is created, and delete the copies.

`Timeout` is the option for that in the Anthropic C# SDK. It takes a `TimeSpan`, which comes from `using System;`, and it replaces the default request timeout. For non-streaming requests that default is 10 minutes, or less depending on `MaxTokens`: below 20,000 it is shorter, down to 30 seconds.

```csharp
using System;
using Anthropic;

AnthropicClient client = new() { Timeout = TimeSpan.FromSeconds(42) };
```

Requests sent through this `AnthropicClient` now use 42 seconds as their timeout. If one chatbot feature needs a different value, `WithOptions` can set `Timeout` for that method call alone.